When the self-hosted Agent Proxy for Claude Code (public beta) shares a Kubernetes cluster with its runners, the runner egress policy should identify the proxy by namespace instead of by address. The standard `claude-runner-egress` policy targets the proxy like this:

```yaml
        - ipBlock:
            cidr: <proxy-ip>/32
```

For an in-cluster proxy pod, that entry gives way to a selector on the proxy's namespace, and the `egress` port becomes the pod's listening port. Keep the Service's cluster IP for the hosts entry alone. The replacement is a `namespaceSelector`:

```yaml
        - namespaceSelector:
            matchLabels:
              kubernetes.io/metadata.name: agent-proxy
```